The Prior Authorization Review skill in Anthropic's anthropics/healthcare repository has Claude display notifications before and after its MCP and WebFetch calls, which fetch the healthcare data used in a review. Its Intake & Assessment subskill gives four reasons for the practice. The notifications create an audit trail of all data sources, they show the thoroughness of the review process, they make decision-making transparent, and they highlight MCP capabilities to the user.